# Pull request comments: the `EXAMPLES` string for an insurance chatbot

**Project:** a Python support bot on the Claude API (`claude-opus-5-6`), following Anthropic's Acme Insurance example.

**Submitted code:**

```python
EXAMPLES = """
What are your hours? Monday to Friday, 9 AM to 5 PM EST.
I want a quote. Sure, what car do you have?
"""
```

**Comment 1: too few samples.** Two exchanges fall short of the recommended minimum of 4–5 "good" interactions. The set should be representative of the ideal customer conversation, and guardrails and tool calls are both allowed in it.

**Comment 2: speakers and boundaries are unmarked.** Acme's five exchanges share one `EXAMPLES` string, and each is wrapped in numbered tags, with `H:` before the customer's words and `A:` before the assistant's.

**Comment 3: the hours reply stops abruptly.** In Acme's first four samples (commercial insurance, business hours, car insurance, electric car insurance), the assistant answers and then asks a follow-up, offering more detail or further help. Suggested rewrite:

```text
<example 1>
H: What are your hours?

A: Our business hours are Monday to Friday, 9 AM to 5 PM EST.
How else can I assist you today?
</example 1>
```

**Comment 4: the quote sample collects too little.** The `get_quote` tool, which signals the application to calculate a monthly premium, declares:

```python
"required": ["make", "model", "year", "mileage", "driver_age"],
```

Asking about the car alone leaves out mileage and driver age and may not yield the year. Acme's quote sample asks four numbered questions: make and model, year of manufacture, approximate miles driven, and the primary driver's age. It then tells the customer that it will use the quoting tool once it has the answers. Please mirror that sequence.